# Worked example: swapping the connect token on a Docker Compose MCP tunnel host (Claude Enterprise)

An operator has received a new connect token, the credential that the tunnel client reads at startup. Two tunnel clients will run for a short time, so she first confirms that the tunnel is under its tunnel client limit. She opens one shell in the deployment directory and uses it throughout.

Storing the new token overwrites the old one, so she checks that her secrets manager has the old value, where it stays until revoked. Then she runs:

```bash
(
  sudo -v && printf 'Connect token: ' && read -rs TOKEN; echo
  [ -n "$TOKEN" ] && printf %s "$TOKEN" |
    sudo install -m 0400 -o 65532 -g 65532 /dev/stdin data/connect-token &&
    sudo ls -l data/connect-token
)
```

A listing with the current time and a nonzero size confirms the write. Next comes the second client, which picks up the new token:

```bash
OLD=$(docker compose ps -aq tunnel-client)
docker compose up -d --no-deps --no-recreate --scale tunnel-client=2 tunnel-client
NEW=$(docker compose ps -aq tunnel-client | grep -v "$OLD")
```

The last command removes the old client only once the new one has authenticated:

```bash
sleep 5; docker logs "${NEW:?}" 2>&1 | grep "at capacity" ||
  { docker logs "$NEW" 2>&1 | grep "relay authenticated" && docker stop "$OLD" && docker rm "$OLD"; }
```

Her first attempt prints nothing, so she repeats it. The second prints `relay authenticated`, and the old client is stopped and removed. A second empty result, or `at capacity`, would have meant removing the second tunnel client instead.